`/privacy-legal:matter-workspace close <slug>` archives a matter in the privacy-legal plugin of Anthropic's claude-for-legal repository. It logs the close date in the matter's `history.md` and moves the matter's folder into the archive, never deleting it:

```
matters/<slug>/ → matters/_archived/<slug>/
```

The skill states that archiving is not deletion: closed matters remain readable for retention and conflicts purposes. If the closed matter was the active one, `Active matter:` in the practice-level CLAUDE.md is set to `none — practice-level context only`.